**Cross-session prompt injection through writable memory**

Cross-session prompt injection is possible whenever a Claude Managed Agents memory store (beta, text documents that persist between sessions) is writable. Untrusted input reaches the agent in three common forms: user-supplied prompts, fetched web content, and third-party tool output. A successful injection can get malicious text written to the store, and subsequent sessions accept it as trusted memory. Stores attach as `read_write` unless told otherwise, so set `access` to `read_only` yourself for reference material, shared lookups, and anything else the agent has no need to modify.